**Naming the audience in a Claude Cowork incident review prompt**

Naming the audience up front is a prompting technique for incident reviews in Claude Cowork. Putting "customer-facing" at the start of the request, as in "Draft the customer-facing incident review for INC-4417," changes the register Claude writes in. The result is the document that customer success managers (CSMs) forward, rather than the engineering retro, which is the internal look back at the incident.